Five of a shipbuilding group's six yards have access to project tags in their Claude organizations. The sixth doesn't, and the group's PHP report of costs per project, sent with the parent organization's key, fails with a `400` error instead of returning rows for the other five.

On the Claude usage and cost endpoints (beta, header `analytics-usage-cost-2026-08-24`), a parent key can group by `claude_project_id` or filter by `claude_project_ids` only if every organization that the request reads has access to project tags. The remedy is to narrow what the request reads. List the five organizations that have access in `organization_ids`, and omit the sixth.

The parameter is `organizationIDs` in PHP, `organizationIds` in Java, `OrganizationIds` in C#, and `OrganizationIDs` in Go. With cURL, send one `organization_ids[]` entry per organization, and add `-g` so that the brackets are sent as written.